**Personal tool servers stop loading in the middle of a session**

Grace administers developer laptops and pushes out a central list of tool servers one afternoon. Engineers using the company's internal coding assistant, already mid-session, report that their own servers no longer load, and they file bugs against the app.

The app is built on the Claude Agent SDK for TypeScript, and version 0.3.326 added a signal for this case. It is a `system/informational` warning tagged `managed_mcp_arrived`. The warning is sent when an administrator's `managed-mcp.json` arrives during a session and the user's own MCP servers, the servers that supply tools, stop loading.

Grace can ask the app's maintainers to run 0.3.326 or later, watch for that tag, and show the warning to the user. Engineers then see that the administrator's file explains the change.